# From product requirement to request: a planning table for signing in with Claude

A product manager for a book club app listed what should happen when members sign in with Claude. The engineer matched each wish to the behavior of this Claude Platform feature, which is in beta and can change. Scopes are the permissions named in the authorization request, and both client types can request all four sign-in scopes.

| Requirement | How it is met |
| --- | --- |
| Know who signed in | Request `openid`, which returns an ID token identifying the person. |
| Greet members by name | Add `profile`, which places the name in the ID token and needs `openid`. |
| Record a contact address | Add `email`, which places the email address in the ID token and needs `openid`. |
| Hold a refresh token | Add `offline_access`. The refresh token represents the other scopes requested. |

The first three rows need no setup, because `openid`, `email`, and `profile` are on from the start in an app created for sign-in. The last row requires turning on **Offline access** on the app's **Permissions** tab beforehand.

The manager also wanted members to skip any organization choice. A request limited to these scopes, with no `connection_type`, needs no organization, so the approval page doesn't ask for one. Every other kind of request, Linked billing included, requires one of the person's Claude organizations. The engineer noted that the app's **Who can link** setting can still restrict sign-in to members of the app owner's organization and should be reviewed.

One wish couldn't be granted as written: forcing a fresh sign-in to Claude. Sending `max_age` or `prompt=login` doesn't cause one. The app can instead read the `auth_time` claim to see when the member last signed in.